# Worked Example: Two Questions About One Report

A TypeScript service needs both a summary and a list of risks from one quarterly PDF. The Claude Files API fits because the PDF is uploaded once and each Messages API request refers to it by `file_id`. The service calls `client.files` with no beta header, on `@anthropic-ai/sdk` 0.119.0 or later.

```typescript
import Anthropic, { toFile } from "@anthropic-ai/sdk";
import fs from "fs";

const client = new Anthropic();

const uploaded = await client.files.upload({
  file: await toFile(fs.createReadStream("report.pdf"), undefined, {
    type: "application/pdf",
  }),
});

const questions = [
  "Summarize the key findings in this report.",
  "List the risks described in this report.",
];

for (const question of questions) {
  const response = await client.messages.create({
    model: "claude-opus-5-6",
    max_tokens: 16000,
    messages: [
      {
        role: "user",
        content: [
          { type: "text", text: question },
          {
            type: "document",
            source: { type: "file", file_id: uploaded.id },
            title: "Q4 Report",
            citations: { enabled: true },
          },
        ],
      },
    ],
  });

  for (const block of response.content) {
    if (block.type === "text") console.log(block.text);
  }
}
```

Both requests carry the same `document` block. Its `source` has type `file` and holds the ID from the upload, and this form works for text documents as well as PDFs. The block also supplies a `title` and enables citations through `citations: { enabled: true }`. The inner loop prints `block.text` only for blocks whose type is `text`.

On the billing side, the single upload is free, as listing or deleting the file would be. The report's content is charged as input tokens when used in messages, and here two requests use it. No expiry was set, so the file remains until the service deletes it.